**The caller values shared by several Claude API tools**

Four strings can identify a caller in certain Claude API tool definitions: `"direct"`, plus the three code execution values `"code_execution_20250825"`, `"code_execution_20260120"` and `"code_execution_20260521"`. In the beta Messages endpoint, the web search versions `web_search_20250305` and `web_search_20260209`, the web fetch version `web_fetch_20250910` and the text editor version `text_editor_20250728` all take these strings. They are listed in an optional array named `allowed_callers`.

```json
{
  "type": "web_fetch_20250910",
  "name": "web_fetch",
  "allowed_callers": ["direct", "code_execution_20260521"]
}
```